# The building blocks of Claude for Legal

Claude for Legal, kept in the GitHub repository anthropics/claude-for-legal, is organized around six kinds of component, each with a fixed location.

The **plugin** is the unit of installation. It is a self-contained bundle for one practice area, held in `<plugin>/`, and it contains skills, agents, hooks and a template practice profile.

A **skill** captures domain expertise, conventions and step-by-step method in `<plugin>/skills/<skill>/SKILL.md`. Claude draws on skills automatically when they are relevant, and a user can also trigger them explicitly as slash actions such as `/commercial-legal:review`, `/privacy-legal:dsar-response` or `/litigation-legal:claim-chart`.

An **agent** is a scheduled or event-driven workflow stored in `<plugin>/agents/`. The renewal watcher, docket watcher and reg-change monitor are examples. Agents work in the background and deliver results by posting to a channel or writing a file.

The **practice profile** is what makes skills specific to one team. Written by `/<plugin>:cold-start-interview` to `~/.claude/plugins/config/claude-for-legal/<plugin>/CLAUDE.md`, it states the playbook, escalation rules and house style in plain English, and all of the plugin's skills read it. According to the README, generic output most often traces back to skipping this setup, which is why the interview comes first.

**Connectors** are MCP (Model Context Protocol) servers declared in each plugin's `.mcp.json`. They link Claude to contract lifecycle management (CLM), document management (DMS), e-discovery, research and productivity systems.

Finally, a **managed-agent cookbook** in `managed-agent-cookbooks/<slug>/` packages an `agent.yaml`, depth-1 subagents and steering examples for headless deployment. It points at the system prompt and skills of the matching plugin, and `scripts/deploy-managed-agent.sh` deploys it.

The README sums up the format this way: "Everything is markdown and JSON. No build step."